# Before and after: asking Claude Sonnet 5.6 for a database rollout plan

**Before**

```text
Plan the move of our orders table to the new schema. How long will it take?
```

Claude Sonnet 5.6 bases rough time estimates on its approximate writing speed, which the API states in a note added to the system prompt. Given a task like this one, it usually estimates as though it does the work. The plan might also have no timeline and no waiting periods between rollout stages.

**After**

```text
Plan the move of our orders table to the new schema. Two backend
engineers will do the work. Include a timeline, with waiting periods
between rollout stages.
```

The revised prompt asks for a timeline and says who will carry it out. Three request-level details go with it.

**Effort.** With no effort level set, Claude Sonnet 5.6 uses `medium`. A planner ported from Claude Sonnet 5.5, where the default is `high`, must set `high` explicitly to stay there. The same level doesn't mean equal thinking on the two models, so try several on real planning tasks before choosing.

**Space.** The speed note adds nothing to the bill. Its text does count toward the context window and toward a task budget if the request uses one, so leave room for it when sizing either.

**Progress.** To show the user something while the plan is being worked out, set `display: "titles"`. Claude Sonnet 5.6 can then stream thinking titles, which are short labels for what it is working on. They replace the thinking summary, and they are in beta on Claude 4 and later models.